**Rules for reusing a `page` cursor when listing Managed Agents sessions**

The `page` cursor of `GET /v1/sessions` in Claude Managed Agents (beta) is an opaque value that carries the `order` (sort direction) of the request it came from. Two uses return a 400 error: sending the cursor with a different `order`, and changing a `created_at` filter so that the cursor's position falls outside it. The other query parameters, `limit` and the remaining filters included, are free to vary from one paginated request to the next.